**Briefing: Cox Communications' Prospect-to-Order Agentic Function**

*Status as of the Q&A with Anthropic published June 25, 2026*

**What it is.** Cox Communications was building a prospect-to-order agentic function for business-to-business (B2B) marketing. Eric Pace, Head of AI, said it goes "full lifecycle against an entire segment." He also described the company's most ambitious piece as an agentic system able to take a whole sales segment from the first signal to a closed order.

**The human role.** Pace said the function would run "not with humans at the helm, but with humans auditing the right parts of the flow."

**Why it matters to Cox.** Pace identified this function as the moment that would prove the AI investment paid off. Mark Greatrex, the company's president, said that finding new sources of profitable growth is among the toughest challenges, and that it would be huge if Cox could restart growth in its core business of residential broadband, wireless and video, or commercial services.

**Time horizon.** Cox wanted the next three months to show what the next three years could look like, according to Pace. He made wider use conditional on results: once the pattern was proven, Cox would have a template to take to any department in the company.

**Governance context.** Pace said Cox handles ideas from its 15,000 colleagues through a funnel. People have latitude to build, provided they work in the construct the company supplies, where use cases can be gated.